**Pausing an integration without deleting it**

Whenever Kwame works on his documentation repository, he has no use for his staging-database integration. His workaround has been to remove the server from Claude Code and paste its settings back from a notes file later.

Claude Code can switch a Model Context Protocol (MCP) server off while keeping its configuration. Kwame types `/mcp` at the prompt and toggles the server off in the panel. Claude Code stops connecting to it but still lists it in `/mcp`, marked as disabled.

The choice is recorded per project in `~/.claude.json`, in one of two lists. `disabledMcpServers` is the opt-out list, which covers user-configured servers like Kwame's. `enabledMcpServers` is the opt-in list for built-in servers that default to off. The notes file is no longer needed.